**Q: I want to start a Claude Code task before bed and check it in the morning. What does it need from me so the night isn't wasted?**

Two things to settle first are a definition of done and a way for Claude to check its own work. Done can be a goal condition, a spec file, or a failing test it has to turn green. The check can be the test suite, a `Stop` hook (a hook is something you configure and Claude Code applies, instead of leaving it to the model), or some kind of review step.

These matter more overnight. While you're watching, you notice missing context within a message or two and supply it. Unattended, nobody tells Claude, and it can spend the whole run building on a wrong assumption.